Greenhouse sensor readings flow into a Rust daemon that asks Claude for a daily watering note. The grower's engineer wants each request recorded for monitoring and is about to add the tracing crates at whatever version Cargo picks.

The Anthropic Rust SDK can emit an OpenTelemetry span, a record of one operation, for each request. Add the crate with its OpenTelemetry feature:

```bash
cargo add anthropic --features opentelemetry-0_33
```

If the daemon doesn't use the OpenTelemetry SDK yet, install it with a console exporter, `opentelemetry-stdout`, which prints spans:

```bash
cargo add opentelemetry@0.33 opentelemetry_sdk@0.33 opentelemetry-stdout@0.33
```

The `@0.33` suffixes matter. The OpenTelemetry crate version has to match the version in the feature's name, and `opentelemetry-0_33` means 0.33. The engineer therefore pins all three crates at 0.33 and moves on to registering a tracer provider, the object that creates spans.